**Briefing: the MDN Claude Connector**

The Claude marketplace includes a listing named MDN, found at https://claude.com/marketplace/plugins/mdn. The listing identifies it as the "Official MDN Claude Connector" and summarizes it in one line: "Search & retrieval of MDN docs & browser compat data".

According to the listing, the connector provides up-to-date search and retrieval across two bodies of material. The first is MDN's web platform documentation, which the summary line shortens to "MDN docs". The second is MDN's Browser Compatibility Data, shortened there to "browser compat data". The statement that this access is up to date is the listing's own claim.

Three tools come with the connector:

- `get-compat`
- `get-doc`
- `search`

Two of these names begin with `get-` and are written with a hyphen, while the third is the single word `search`. All three are written in lowercase. The listing presents the tools by name, under the heading "Tools", and it carries an "Add to Claude" link that opens in a new tab.